**What the Botify plugin for Claude includes**

The Botify plugin for Claude, listed in the Claude marketplace, includes two skills, named `botify-mcp` and `botify-tables-sql`. Both work with Botify MCP, the connection that Botify offers between AI assistants and its platform. The first skill, `botify-mcp`, covers calling Botify MCP tools correctly. The second, `botify-tables-sql`, covers querying Botify's data warehouse with BigQuery Standard SQL.